Zero data retention (ZDR) is one of the data handling categories on Claude Platform, and thinking is eligible for it. Thinking is the feature that lets Claude reason through a problem before answering. The eligibility comes with a condition: restrictions apply to the group of models called Covered Models. The endpoint that this status concerns is `/v1/messages` when it is used with `thinking`.